**Where does a finished job's result go if Claude's last reply was discarded?**

It goes in the `user` message that was sent most recently. Picture a video transcode that is running as an async tool call on the Claude Messages API. Claude's reply comes back with nothing in it, or it hits `max_tokens` halfway through a tool call, and the application doesn't keep it. When the transcode completes, the earlier `user` message is still the final entry in `messages`, so the new `tool_result` is placed there. This is the async tools rule for a response that the application leaves out.